**Decision guide: does the Owkin plugin match a research question?**

A researcher browsing the Claude marketplace can compare a project against Owkin's listing, found at claude.com/marketplace/plugins/owkin, by asking four questions.

**Is the project in biology?** The Owkin plugin lets users interact with AI agents built for biology. Owkin describes its purpose as building such agents to accelerate drug discovery and to de-risk clinical trials.

**Which agent would do the work?** HistoPLUS is the agent that the Owkin connector currently powers, according to the listing. Evaluating the plugin therefore means evaluating what Owkin says about HistoPLUS.

**Does the data match?** Owkin states that HistoPLUS works from H&E slides, meaning hematoxylin and eosin stained tissue slides, that come from the TCGA database (The Cancer Genome Atlas). The agent turns them into insights that the listing describes as granular and queryable. A question that can be posed about H&E slides in TCGA fits this description.

**Is the analysis one that Owkin names?** The listing gives three uses of HistoPLUS, matched here to the need each one addresses:

| Research need | Use stated by Owkin |
|---|---|
| Measuring cell populations | Quantifying distinct cell types |
| Studying a tumor's spatial setting | Analyzing complex spatial tumor microenvironments |
| Testing a hypothesis across a cohort | Validating hypotheses through cohort-level survival analysis |

For example, a researcher whose hypothesis calls for survival analysis across a cohort falls under the third row, while one who needs distinct cell types quantified falls under the first. All three capabilities are Owkin's claims in its Claude marketplace listing.